**Which Claude models lock me into adaptive thinking with no off switch and no budget?**

*Planning a migration, so I'd like the complete list.*

Ten models return a 400 error for both `thinking` type `"disabled"` (no thinking) and `"enabled"` (extended thinking with `budget_tokens`) on the Claude Messages API:

- Claude Fable 5.2, Fable 5.1, and Fable 5
- Claude Mythos 5.2, Mythos 5.1, and Mythos 5
- Claude Opus 5.6 and Opus 5.5
- Claude Sonnet 5.6 and Sonnet 5.5

Each of them runs adaptive thinking, deciding whether and how much to think, when you omit the field, and each accepts an explicit `{"type": "adaptive"}`. Claude Sonnet 5.5 has one extra option, `"between_tools"`, which drops up-front thinking at `high` effort or lower. To cut cost or latency on these models, lower `output_config.effort`.